**Q: I'm tired of hand-writing JSON schemas for my Claude tools in Python. Can the SDK work them out from my functions?**

Yes, when you use the tool runner, the beta helper that runs your tools automatically. In the Anthropic Python SDK, put the `@beta_tool` decorator on a function that has type hints and a docstring. The decorator inspects the function's arguments and docstring and derives the JSON schema. Here, an `Args:` section in the docstring describes each parameter:

```python
from anthropic import Anthropic, beta_tool

@beta_tool
def calculate_sum(a: int, b: int) -> str:
    """Add two numbers together.

    Args:
        a: First number
        b: Second number
    """
    return str(a + b)
```